Removing instructions that look expensive does not always lower the bill. One measured cleanup for a Claude-powered app began with an audit that marked a dated prompt opener as an easy saving, yet the trimmed version failed to reduce cost, since the number of turns and the growth of context governed what each run cost. The opener had demanded plan files, a re-read following each edit and the full test suite following each change. Instructions of that kind are called turn-inflating ritual.